**Comparison: `web_search`, `write` and `default_config` in `anthropic_beta_agent`**

Three blocks under `tools.agent_toolset_20260401` in the `anthropic_beta_agent` data source share a common core and differ in how much they add to it. The data source belongs to the Anthropic Terraform provider, a public beta provider for managing an Anthropic organization and Claude Managed Agents resources as code, and it reads a Managed Agents agent. Every attribute compared here is read-only.

| Block | `enabled` | `permission_policy` | Further attributes |
|---|---|---|---|
| `configs.web_search` | Boolean | yes | `allowed_domains`, `blocked_domains`, `user_location` |
| `configs.write` | Boolean | yes | no others |
| `default_config` | Boolean | yes | no others |

`configs.write` is the smaller of the two tool blocks. It reports a Boolean called `enabled` and a `permission_policy`, and nothing else. `default_config` has exactly that shape as well, with the same two attributes, although it sits one level higher: directly under `agent_toolset_20260401` and not inside `configs`.

`configs.web_search` is the larger one, with five attributes in total. Besides the shared pair it carries two lists of strings, `allowed_domains` and `blocked_domains`, and the nested `user_location`.

Where the three blocks agree completely is the policy. In each of them `permission_policy` is described as the permission policy for tool execution, and in each it contains three nested options with identical names:

- `always_allow`
- `always_ask`
- `auto`

The paths therefore follow one pattern. Under `tools.agent_toolset_20260401`, the `auto` option appears as `configs.web_search.permission_policy.auto`, `configs.write.permission_policy.auto` and `default_config.permission_policy.auto`.